Yusuf, an IT historian at a manufacturing firm, is writing up why the company's 2024 pilot chose Claude for reading long equipment manuals, calling an inventory system and handling more than plain text. He needs the capabilities as they were described then.

The evaluation set of the Claude Cookbook guide "Retrieval augmented generation" (July 2, 2024, written for the Claude 3 era) lists four that made Claude suitable for enterprise use cases at that time. They were a 200K token context window, tool use for integration with specialized applications, multimodal input, and enterprise-grade security and data handling for sensitive information.

In his write-up, Yusuf can match the context window to the long manuals, tool use to the inventory system, and multimodal input to the non-text material. He should date the list to July 2024, because it describes the Claude 3 era and not current models.